Sometimes a user wants a Claude conversation that makes no use of existing memory and leaves nothing new in it. The way to get both effects, including for a conversation that describes a Claude Cowork task, is to open the **+** menu and switch off **Memory**. This needs to be done ahead of time, before the conversation begins.